**A 400 that may have started an irreversible removal**

An HTTP 400 usually looks like a refusal, but for External Storage in the `draining` state the Claude API can return it after beginning a removal with no way back. A caller in this position retrieves the storage and checks its `status.removal_started` field. A value of true means a second delete request is needed later to complete the removal. This behavior belongs to the beta Delete External Storage endpoint, `DELETE /v1/organizations/external_storage/{external_storage_id}`.